**We have two organizations: one for internal work, one that serves customers we offer EFS to. Do both follow the same Access Transparency rules?**

They don't. When you offer Enterprise Frontier Safeguards (EFS) to your own customers, a different set of rules governs Access Transparency, the feature that records when someone at Anthropic views your data. Those rules are confined to the organization that carries your customers' traffic, so in your setup they apply to the customer-serving organization and not to the internal one.

The platform doesn't change this. It holds on Claude Platform, on Claude Models on Google Cloud (Anthropic managed) and on Claude Platform on AWS. Look up the separate rules for the customer-facing organization before assuming the usual per-workspace triggers describe it.